**We archived a workspace last week, and now listing its service accounts through the Claude API gives me a 400. Did I break something?**

That is the expected behavior. The beta List Service Account Workspace Members endpoint, `GET /v1/organizations/workspaces/{workspace_id}/service_accounts`, returns 400 when the workspace is archived.

To audit memberships of an archived workspace, come at it from the service account's side and call `GET /service_accounts/{id}/workspaces` instead. Keep using the workspace-based endpoint for workspaces that have not been archived, with an OAuth access token that has the `org:admin` scope, since that endpoint does not accept Admin API keys.